**Naming a Primary Owner for the Enterprise Admin Console**

The Primary Owner named in a request for the Enterprise Admin Console, Anthropic's hosted configuration console for Claude Desktop 3P, determines whether sign-in is shared. If an existing Claude organization has verified your domain, name that organization's Primary Owner. The new organization then uses the same single sign-on connection, SCIM directory, and verified domains, and the existing organization doesn't change. When you want several new organizations, verify the Primary Owner's email domain in the first one before asking for the next.